**`mcp__plugin_<plugin-name>_<server-name>__<tool-name>`**

`mcp__plugin_<plugin-name>_<server-name>__<tool-name>` is the callable name format in Claude Code for a tool from a Model Context Protocol (MCP) server bundled in a plugin. It contains both the plugin's name and the server's key. Any character other than `A-Z`, `a-z`, `0-9`, `_` and `-` becomes `_`. A `query` tool on the `database-tools` server in a plugin called `my-plugin` is callable as:

```
mcp__plugin_my-plugin_database-tools__query
```